The Brand24 app for Claude names four audiences in its Claude marketplace listing: marketers, PR specialists, agencies and analysts. For these users, the listing says, the app helps "turn online conversations into actionable insights in seconds." That claim about speed and usefulness is the listing's own. The app works by letting users ask Claude questions that are answered from their Brand24 data.